**Q: I heard MCP is moving to a single HTTP transport. My server runs locally as a subprocess. Does that mean stdin/stdout is going away?**

The plan keeps stdin/stdout in use for local servers. The Model Context Protocol (MCP) roadmap updated 2026-11-16 lists an item called "HTTP over stdio", owned by the Transports Working Group. Under it, Streamable HTTP becomes the single binding, and local servers speak it over stdin/stdout. The maintainers believe that HTTP/2 over stdio can provide multiplexed HTTP transport while retaining the security and lifecycle guarantees of a subprocess. That is a stated belief about planned work: the roadmap reflects current thinking, and the item may be delivered differently than described or deferred.